# Decision guide: Unix sockets in the Claude Code sandbox

Claude Code has two settings under `sandbox.network` that let sandboxed commands connect to Unix sockets. The platform decides which one is available.

**On macOS, list the sockets you need.** `allowUnixSockets` is an array of socket paths. It is unset by default, and the macOS sandbox then blocks every Unix socket.

```json
{
  "sandbox": {
    "network": {
      "allowUnixSockets": ["~/.ssh-agent.sock"]
    }
  }
}
```

Weigh each path, since a single one can grant broad access. Listing `/var/run/docker.sock` lets a sandboxed command control the Docker daemon.

**On Linux or WSL2, the choice is all or none.** The sandbox there uses a seccomp filter that blocks `socket(AF_UNIX, ...)` calls and can't inspect socket paths, so Claude Code ignores `allowUnixSockets`. Use the Boolean `allowAllUnixSockets` instead:

| Value | Effect |
| :- | :- |
| `false` (default) | Unix-socket connections are blocked: on macOS except paths in `allowUnixSockets`, on Linux and WSL2 through the seccomp filter |
| `true` | Commands can connect to every Unix socket, including the Docker socket, which can give control of the host |

Before choosing `true`, consider two further effects. On Linux and WSL2 it also permits connections to VM sockets, the `AF_VSOCK` address family. On WSL2 it reopens the interop socket that launches Windows binaries such as `cmd.exe` and `powershell.exe`.

**Which file?** Both keys can go in user, project, local, or managed settings, but project and local settings are subject to limits.